**`expected`: contents depend on the grader**

`expected` sits next to the input in most cases of an eval for a Claude-powered app. The name suggests a ground-truth answer, but the grading method decides what goes in it:

- **Programmatic check** (code tests the output): the literal target value.
- **Pairwise comparison** (a judge picks the better of two outputs): the baseline response.
- **Pointwise rubric** (a judge scores one output): possibly the rubric text written for that case.

Its shape follows from the grader, not the reverse.